**Q: As I understand it, the Claude Messages API gives me two options for tools: let the model choose, or force one named tool. Have I got that right?**

No, there are four options. The `ToolChoice` type sets how the model should use the tools you provide, and it is a union of four variants:

- `ToolChoiceAuto` lets the model decide by itself.
- `ToolChoiceAny` has the model use any available tool.
- `ToolChoiceTool` has the model use a specific tool.
- `ToolChoiceNone` has the model not use tools at all.

The two you described are `ToolChoiceAuto` and `ToolChoiceTool`. Your list was missing `ToolChoiceAny`, which asks for tool use without naming the tool, and `ToolChoiceNone`, which rules tool use out.